In the marketing-claims-review skill of Anthropic's claude-for-legal product-legal plugin, each citation keeps a tag showing where it came from. Tool-retrieved citations carry `[Westlaw]`, `[CourtListener]`, `[FTC site]`, `[NAD]`, `[platform policy]` or the MCP tool name. Web-search citations remain `[web search — verify]`, and citations a user supplies from substantiation files remain `[user provided]`. Claude is told never to strip or collapse the tags, because the tiering surfaces the real verification work and "a reader who verifies everything verifies nothing."